**Q: We run a mix of older Claude models. Which migrations to Claude Fable 5.2 break on thinking or tool choice?**

Every Claude Fable 5.2 request follows two Messages API rules. Adaptive thinking is always on, so disabling thinking or using `budget_tokens` returns a 400 error. Forced tool use isn't supported, so `tool_choice` of `{"type": "any"}` or `{"type": "tool", "name": "..."}` also returns a 400. The impact depends on your starting model:

| Coming from | Breaking rules |
| --- | --- |
| Claude Fable 5.1, Claude Mythos 5.1, Claude Opus 5.6, Claude Opus 5.5 | Neither |
| Claude Fable 5, Claude Mythos 5 | Forced tool use only |
| Claude Opus 5 or an earlier Claude Opus model | Both |

Claude Fable 5 and Claude Mythos 5 already have adaptive thinking always on, which is why only one rule affects them.